Stopping a long MCP tool when it is cancelled is handled differently in Python and TypeScript. With fastmcp, asyncio cancellation does the work, and a handler needs no explicit check provided that it is properly async. A TypeScript handler makes the check itself inside its loop, as the server-capabilities reference of the `build-mcp-server` skill shows:

```typescript
if (extra.signal.aborted) throw new Error("Cancelled");
```

The object read here, `extra.signal`, is the `AbortSignal` that the SDK provides.